**Our postmortems usually end with a loose to-do list. What do the team conventions in the "Ship Your First Managed Agent" workshop expect on each of those items?**

Two things: an owner team and a priority. The rule appears in `memory-seed/postmortem-conventions.md`, the conventions file for the workshop's fictional e-commerce team in the anthropics/cwc-workshops repository, and it reads: "Every action item has an owner team and a priority." It applies to all action items in a postmortem, so an item missing either one falls short of the convention. The owner it asks for is a team.